# Questions and Answers About the XMemo Plugin for Claude

**What does the XMemo plugin connect to?**
XMemo, a memory plugin in the Claude marketplace, includes a connector called Xmemo. That connector links to xmemo.dev.

**How many skills come with it?**
Six skills, each a named procedure for a certain kind of task, are included. They are audit-progress, brainstorm, checkpoint, distill-session, get-started, and handoff-work.

**Which skill is for someone who has never used XMemo?**
The get-started skill is aimed at newcomers. Its stated goal is a useful first result in under a minute from install. It is used when a person has just installed or connected XMemo, is new to it, or asks how to start or what XMemo can do.

**Another agent reports that a task is complete. Can Claude check that claim?**
Verifying another agent's completion report is one of the cases that audit-progress is meant for. The skill measures implementation or project progress against the approved XMemo plan, the checkpoint (the project's saved working state), recorded decisions, and current evidence.

**Which events does the plugin hook into?**
Hooks are components tied to named events, and XMemo includes seven. SessionStart runs when a session starts, and SessionEnd runs when one ends. PreCompact runs before a conversation is compacted, while Stop runs when Claude finishes responding. The other three, PostToolBatch, StopFailure, and TaskCompleted, appear in the marketplace listing by name only.